**The `stop_reason !== "tool_use"` branch in the TypeScript MCP client**

The check `response.stop_reason !== "tool_use"` ends the query loop in the TypeScript "Build an MCP client" tutorial for the Model Context Protocol (SDK 2.0.0 or higher). It runs after `"refusal"` and `"max_tokens"` have been handled separately. The reply is saved to `this.messages` as an assistant message only if it has at least one content block, because Anthropic's Messages API rejects an empty assistant message.

```typescript
if (response.stop_reason !== "tool_use") {
  if (response.content.length > 0) {
    this.messages.push({ role: "assistant", content: response.content });
  }
  break;
}
```